**Q: We're on Claude Platform on AWS and setting up our own encryption key for a workspace. A colleague mentioned a separate value used for key validation. Do we need it, and is there an order we should follow?**

You don't have one. The documentation for the Anthropic Terraform provider's `anthropic_beta_workspace` data source says that the required configuration for a customer-managed encryption key (CMEK) includes a separate value used during key validation, unless the organization is on Claude Platform on AWS. On that platform, your organization's own key is validated against the Workspace's own `compartment_id`, the identifier of its encryption compartment, when the key is attached. Order matters here: if your key policy uses the compartment condition, add the `compartment_id` value to that condition before attaching the key.